**Three modules in my Rust app need to talk to Claude, and my key arrives as a string from our config loader. One client each?**

Build one `Client` and give each module a clone of it. That is the intended pattern for the Anthropic Rust SDK (beta). Because you already hold the key as a value, construct the client with `Client::new(key)`, which takes an explicit key:

```rust
use anthropic::Client;

let client = Client::new(key);
let for_search = client.clone();
let for_summaries = client.clone();
```

If you'd rather not pass a key in code, the zero-argument constructor is `Client::from_env()?`. Whichever constructor you choose, call it once and clone the result wherever another part of the program needs Claude API access.